**Showcase examples with /analyze-code**

The marketplace guide in plugin-dev's command-development skill recommends showcasing a Claude Code slash command with a compelling demonstration. Its illustration is a made-up `/analyze-code` command running a quick security audit. The demo has three parts: an invocation ready to try, a "What you'll get" list of benefits, and sample output.

```
/analyze-code src/ --security
```

The benefits listed in the example are security vulnerability detection, code quality metrics, performance bottleneck identification and actionable recommendations.